**`wheelScrollAccelerationEnabled`**

`wheelScrollAccelerationEnabled` is a `settings.json` key that controls wheel acceleration in Claude Code's fullscreen rendering, a research preview. With acceleration active, Claude Code raises the scroll rate when you spin the wheel quickly, so a fast spin travels farther than an equal number of slow notches. This is separate from the base scroll speed. Set the key to `false` for a constant rate per notch:

```json
{
  "wheelScrollAccelerationEnabled": false
}
```

The setting requires Claude Code v2.1.174 or later.